**How to get a draft through the pre-delivery gate of `/ip-legal:cease-desist --send`**

Step 7 of send mode in the ip-legal plugin's cease-desist skill (Anthropic's claude-for-legal repository) is a "loud gate" headed "BEFORE THIS DRAFT GOES ANYWHERE". Claude is instructed to display it verbatim before showing the draft in chat or writing the .docx.

1. **Read the warnings.** The gate says the text is a draft for attorney review, not a letter to send. Sending can trigger a declaratory judgment action in a jurisdiction the recipient chooses, and a well-funded recipient can use the letter to pick a hostile forum. Overbroad or bad-faith assertions can be turned against the sender through §43(a)(1)(B) claims, Rule 11 sanctions, or attorneys' fees under the Lanham Act / Copyright Act. The dispute may not settle cheaply.

2. **Confirm five points.** The rights are valid: registered, as pulled from the register and not assumed, or solidly common law with evidence of acquired distinctiveness. The claim is colorable, meaning a reasonable practitioner would make it on these facts. The demand is proportionate. Whoever has authority to start a fight has approved. The Step 5.5 counterparty diligence was presented and confirmed, a requirement that is not conditional.

3. **Check the matter-specific fields.** These show the approver from the C&D (cease-and-desist) row of the practice profile's approval matrix, any automatic escalations triggered (customer, bigger counterparty, patent, press-attracting and so on), and the parallel-path status for marketplace conduct: filed, queued, declined or not applicable.

4. **Respond with substance.** The skill treats a blank acknowledgment as worse than no gate, and it tells Claude not to write the .docx or mark the draft ready without explicit engagement.